**Q: Is the MCP events effort basically building a message bus? And will it rework notifications like `notifications/tools/list_changed`?**

It is not building a message bus. The Model Context Protocol (MCP) Tasks and Events Working Group excludes general-purpose pub/sub (publish/subscribe) infrastructure beyond what the MCP protocol requires. On existing notification primitives such as `notifications/resources/updated` and `notifications/tools/list_changed`, the exclusion has a condition: modifications are out of scope when they do not relate to proactive server-initiated delivery. A change to one of those notifications for some unrelated purpose is therefore not this group's work. Its focus stays on Tasks and on how servers proactively tell clients about state changes.